**Q: We call Claude Opus 5.6 from Go and want to spend less. What are the current ids for a cheaper tier?**

The current-generation cheaper options are `"claude-sonnet-5-6"` and `"claude-haiku-5-5"`. Look closely at the version suffixes, because they differ: the Sonnet id ends in `5-6` and the Haiku id ends in `5-5`.

With the Anthropic Go SDK, you select either one through the `Model` field of `anthropic.MessageNewParams`, replacing `"claude-opus-5-6"`:

```go
Model: "claude-sonnet-5-6",
```

or

```go
Model: "claude-haiku-5-5",
```

The field accepts a plain string id on every SDK version. When stepping down in price, use these current-generation ids for your Claude API requests.